In Anthropic's Claude Code, Level 2 workshop, the step named "Split the work" deals with a project that has already been divided into pieces. Participants run those pieces in parallel with subagents, a Claude Code topic that the Level 1 workshop covers. Afterward they bring the pieces back together.